**I'm new to AWS and was asked to get Claude Code running in our GitLab pipeline on Amazon Bedrock. What has to exist on the AWS side first?**

Claude Code GitLab CI/CD (beta) needs three things in AWS before a Bedrock job can run:

1. An AWS account with Amazon Bedrock access to the Claude models you want to use.
2. GitLab configured as an OIDC identity provider in AWS IAM, which lets GitLab CI jobs assume an IAM role without static keys.
3. An IAM role with Amazon Bedrock permissions and a trust policy restricted to your GitLab project and refs.

On the GitLab side, you also define the CI/CD variables `AWS_ROLE_TO_ASSUME` (the role's ARN) and `AWS_REGION` (the Amazon Bedrock region).